Someone building a remote or multi-client MCP server should choose streamable HTTP, which offers bidirectional communication over HTTP, and not the transport that was deprecated in its favor. That deprecated transport is SSE. Anthropic's MCP server best practices reference, found in the mcp-builder skill of the anthropics/skills repository, advises avoiding SSE and gives the deprecation as the reason.